A law firm can have a very high density of knowledge workers, while a manufacturer's is lower because many of its employees work on the shop floor. Anthropic sales leader Travis Bryant gives this contrast to explain knowledge-worker density as an account-scoring dimension. He also scored public AI commitments, using mentions on a company's open jobs page as the measure. Both dimensions belonged to the industries rubric, distinct from the tech rubric, in his Claude Cowork account scoring.